**`Esc` in Claude Code**

Pressing `Esc` stops the turn Claude is currently working on. Everything up to that point is kept, so you can type a new instruction and redirect Claude from where it stopped. Background subagents are handled separately: these are agents Claude has delegated work to that run alongside the main conversation, and in the terminal you stop them with their own stop shortcut.